`input(Class<T>)` and `contentAsJson(Object)` are the pair of JSON helpers that the Anthropic Java SDK offers for class-based tools in its beta API. The first, on `BetaToolUseBlock`, parses a tool call's JSON parameters into an instance of the tool class. The second, on `BetaToolResultBlockParam.Builder`, passes a result object back to Claude. Here `GetWeather` is a tool class and `Weather` is a result class with a public `temperature` field:

```java
GetWeather tool = toolUseBlock.input(GetWeather.class);

BetaToolResultBlockParam result = BetaToolResultBlockParam.builder()
    .toolUseId(toolUseBlock.id())
    .contentAsJson(new Weather("unknown"))
    .build();
```